The `themes/` directory of theme-factory, a styling skill in Anthropic's anthropics/skills repository, holds the definition of each theme. Every theme has a file there with its complete specification, including the color palette with hex codes and the font pairings for headers and body text. A separate file, `theme-showcase.pdf`, presents all 10 pre-set themes visually.